A chat front end built on Claude Managed Agents forwards a user's follow-up as a `user.message` event and gets a 400 back. One cause is a session paused at its budget, and resending the message will fail the same way. Only two actions resume such a session: changing its budget or removing it. The front end can confirm the cause by listing the session's events and reading the latest `session.status_idle` event, whose `stop_reason` in this state is `budget_reached`.